**Briefing for administrators: enforcing guardrails in Claude Code**

**The problem.** Teams may write "never do this" in CLAUDE.md, the project file that Claude Code loads into context. Anthropic's article "Steering Claude Code", dated June 18, 2026, said that an instruction is the wrong tool when something absolutely must not happen. Claude will follow it most of the time, the article said, but the model can fail to follow a prompted rule under pressure, in a long session, in an ambiguous situation, or because of a prompt injection in a file accessed as part of the task.

**The requirement.** A real guardrail has to be deterministic. The article named hooks and permissions as the enforcement methods.

**The mechanism.** Hooks are commands, HTTP endpoints or LLM prompts that a user defines and that fire on specific lifecycle events, including tool calls, file edits and session start. To block a specific command before it executes, use a `PreToolUse` hook. It can inspect any tool call, and exit code 2 denies the call. The article recommended hooks for other deterministic jobs as well, such as running linters after edits and posting to Slack on completion.

**Where hooks are registered.** There are three places: `settings.json`, managed policy settings, and the frontmatter of a skill or agent.

**Scope across the organization.** Managed settings are deployed by an administrator, and a user's local config cannot override them. Anthropic says they are the only way to enforce a guardrail that is both deterministic and organization-wide.